An IT engineer at a game studio maintains a browser extension that screens what staff type to Claude. It must be installed on every laptop, and it misses anyone working outside the browser.

For a Claude Enterprise organization, Inference hooks move that check off the device. The hook runs on Anthropic's servers, after the request leaves the client and before the model runs. There it asks the organization's AI security server, an HTTPS service that the studio or its security vendor operates, for an allow or deny verdict. Because of that position, it applies uniformly to every governed request across all Claude products in the organization, with nothing to install or deploy on user devices.

Uploads have narrower coverage. File checks, which are in beta, also run on Anthropic's servers, but they cover only some uploads on claude.ai.